Omar hosts a pub-quiz agent, and one saved revision of its notes contains the answers to next month's final round. He wants to black out that single revision from Python and has been searching for a delete call on it.

In the Anthropic Python SDK, those revisions are beta memory versions, nested under a memory store. The resource `client.beta.memory_stores.memory_versions` lists `retrieve`, `list` and `redact`, and `redact` is the one that fits:

```python
version = client.beta.memory_stores.memory_versions.redact(
    memory_version_id,
    memory_store_id=memory_store_id,
)
```

This sends POST /v1/memory_stores/{memory_store_id}/memory_versions/{memory_version_id}/redact and returns a `BetaManagedAgentsMemoryVersion`. The signature is `(memory_version_id, *, memory_store_id)`, so the version's ID goes first, the store's ID is passed by keyword, and there is no `**params` argument.